**Q: While creating a scheduled task in Claude Code Desktop at work, the model menu says "Default · Sonnet 4.6". Does every run get that model if I leave it?**

Almost every run. That label appears when **Only on this computer** is on and your account can use a model your organization set in managed settings. The button shows **Default** plus that model's name, here Sonnet 4.6. Where Desktop can't name the model, it reads **Default · Set by admin** instead.

If you keep **Default**, Desktop starts runs with your organization's model. There is one exception: a catch-up run that starts as the app opens can use the runtime default for your account instead.